Sofia's JavaScript check for Claude Code add-ons never matches anything. She copied `$.process.run` from a validation printout into her blocked list, and add-ons that launch programs still load.

Her check is a policy mod hooking `plugin.register`, the event fired when another mod (a plugin that runs code inside Claude Code) is about to load. The field `e.uses.calls` lists the mods API methods the loading mod calls, each written `namespace.method`, without the `$.` that `claude plugin validate` prints. The entry to match is `process.run`.

She should also read `e.tier`, which says where the mod would run: `prepend`, `user`, `append`, or `builtin`. Every mod a person installs is `user`, so this test targets only those:

```javascript
const risky = e.tier === 'user' && e.uses.calls.includes('process.run')
```